**Checking on the Claude Code supervisor from the shell**

Is the supervisor reachable? Which process ID and version does it have, where is its socket directory, and how many background sessions are live? These questions concern the service that hosts background sessions for Claude Code agent view (research preview), and answering them doesn't require opening the files under `~/.claude`. One shell command reports all of these values: `claude daemon status`.